A Ruby assistant for a community garden answers planting questions by calling weather and soil tools, and season-long threads get large. Its developer once set `context_token_threshold` to 30,000 inside `compaction_control:` so that history would be summarized early.

That option is gone from the Ruby SDK for Claude API version `2026-10-21`. Automatic summarizing now comes from server-side compaction, which happens inside the API instead of through an extra client request. The trigger `value` takes over from `context_token_threshold`, but it must be 50,000 tokens or more, so 30,000 can't carry over.

```ruby
runner = client.beta.messages.tool_runner(
  # ...
  betas: ["compact-2026-01-12"],
  context_management: {
    edits: [{type: :compact_20260112, trigger: {type: :input_tokens, value: 100_000}}]
  }
)
```

The feature needs the `compact-2026-01-12` beta shown here. The example compacts at 100,000 input tokens, and 50,000 is the lowest value the garden app could choose.